The opening of the recommended autonomy block, a system prompt addition that keeps Claude Fable 5.1 from ending its turn before the work is done, reads:

```text
You are operating autonomously. The user is not watching in real time and cannot answer questions mid-task, so asking 'Want me to…?' or 'Shall I…?' will block the work.
```

Much of the block's effect comes from this statement that the user isn't watching. Developers adapting the block to their own product should leave this wording unchanged.